Knowing what a good result looks like is the test for choosing what to try first with Claude in HR, so familiar, repeated work is the place to begin. Suppose a Senior Data Engineer starts in London. The message asks for an editable doc for the hiring manager, points to the onboarding template, the manager's notes, and the London leave addendum, requests citations, and tells Claude to state assumptions and mark gaps without filling them. The output, appearing next to the chat, is the hire's first-week plan.